# Three ways of grounding Claude Tag in data: Anthropic, Descript and Orderful

Claude Tag lets a team tag @Claude in Slack and have it work with connected tools. Anthropic's November 2026 guide for startups describes three self-serve data deployments, and each anchors Claude's answers in something that the organization maintains.

| | Anthropic | Descript | Orderful |
|---|---|---|---|
| Grounding | Governed data and the definitions analysts use, kept in a versioned repo that Claude re-reads in every conversation | The company's dbt models | A semantic layer that encodes agreed definitions and metrics |
| Scope | Questions posted in a data channel | First-line support for data requests and initial analyses from product, growth, RevOps and finance | Conversational analytics and full data builds, from a Slack question to a dashboard merged to production |

**Anthropic** reported a coverage figure for one of its data channels over a month: Claude Tag answered more than 75% of the questions that people posted, typically within a minute or two.

**Descript**, an AI-powered video editing platform, uses Claude's output as a signal. Its data team follows the artifacts that Claude produces to find the data assets that matter most across teams, and it spends its time on strategic questions and on building context.

**Orderful** lets anyone carry a question through to a production dashboard, and its semantic layer means that answers and builds share the same definitions. CTO Piers MacDonald named three reasons for trusting the output: "a semantic layer constrains the SQL, CI gates the builds, and there's a process for agreeing on definitions. Without those, you get confident-looking wrong answers." By his account, connecting Claude Tag took under 30 minutes, but only once those guardrails were in place.